**Q: Is the OneSignal connector for Claude only good for drafting messages? I assumed it couldn't help when something goes wrong with a campaign.**

That assumption is too narrow. The Claude marketplace listing for the OneSignal MCP server, which connects AI agents to OneSignal's customer engagement platform, names troubleshooting as one of its uses. According to the listing, agents can troubleshoot delivery and engagement issues, answer product and campaign questions, and generate insights. Helping to create personalized messaging is a separate item in the same description. So a marketer whose campaign has a delivery problem, or one with a question about how a campaign is doing, falls within the uses that the listing describes.